A dental-supply wholesaler's ordering assistant runs Claude on Amazon Bedrock in one region and on Claude Models on Google Cloud (Google managed) in another. Every request is tagged with the ordering clinic's identifier. A developer notices that the staging config still holds identifiers copied from an old spreadsheet, yet every call returns an answer, so she assumes the identifiers must be current.

That conclusion doesn't hold. The tag is a user profile ID, which attributes a request to one end customer. On both of these platforms, an ID that matches none of your user profiles may still get a successful response. What they reject with a `400` is a malformed ID (on Bedrock, on the requests that can carry a user profile ID). She should replace the spreadsheet values with IDs of user profiles the company created, and send them only from linked AWS accounts and Google Cloud projects.